**DNS hasn't updated yet: is the record still good next week?**

Yes, as long as fewer than 30 days have passed since the Claude Console first showed it. A developer proving a domain for a Linked billing app (Claude Platform OAuth, beta) who sees **Not proven** can leave the dialog box and return, restarting the publish or redoing the same edit to get the identical record. Past the 30 days, **Check** reports expiry and a replacement has to be added to DNS. The button that issues it is **Get a new record**.